# Questions about long jobs on a Slurm cluster with Claude Science

Claude Science can reach a cluster in two ways: remote control, where code runs in a sandbox, and SSH from the Claude desktop app.

**Are my Slurm jobs sandboxed over SSH?**
No. Over SSH, Claude runs your Slurm jobs and your own programs as shell commands, without a sandbox.

**Can I close my laptop while Claude works over SSH?**
No. Your computer has to remain awake, and the Claude desktop app has to remain open.

**I connected a Linux machine with remote control and let code change my files. Why can't my batch job write to those folders?**
That permission doesn't extend to Slurm batch jobs in the sandbox. They keep read-only access to those folders, whether you switched **File access** to **Read and write** for every chat or allowed a single folder in one chat.

**A program I left in `tmux` broke after I started a new SSH chat. What happened?**
Package cleanup is one possible cause. SSH chats on a machine that uses Slurm don't share package environments, and when environments aren't shared, starting a chat can delete the Python and R packages of inactive chats to recover disk space. A program still running with those packages can break.

**Did I lose anything?**
Your work files stay. Returning to the inactive chat makes Claude reinstall its packages, apart from any that were added with shell commands.

**How do I avoid this next time?**
Before starting a long-running program, ask Claude to create a separate environment for it.